The Confluence tips in Tribe AI's Brand Voice plugin number four. Because Confluence spaces often have hierarchical page trees, the discover-brand skill should find the brand root page and explore its children. It should check recently updated pages, since brand guidelines evolve. Pages with many watchers deserve attention, as that indicates important shared content. Finally, attachments should be searched for PDF brand guides uploaded to Confluence pages.